**Briefing for reviewers of a TRES Finance balance validation report**

*Subject.* The report comes from `tres-asset-balance-validation`, a skill in the TRES Finance plugin for Claude Code that checks TRES Finance wallet balances against DeBank.

*What you receive.* There is an HTML version and a PDF version. The report has five parts: summary cards, a filter bar (present in HTML only), a card per wallet, a list of skipped wallets with the reason each was not validated, and Notes & Caveats.

*What was left unchecked.* Non-EVM wallets are not validated; the skill tells Claude to skip them and list them under "Skipped wallets". A DeFi position is also skipped, rather than allowed to crash the run, when its position ID cannot be extracted.

*What is flagged.* If an empty token list comes back for a wallet that is not empty, Claude is told to flag that wallet as suspicious.

*Why figures may differ.* The skill offers these explanations:

- TRES balances are current only as of the last sync time. On-chain activity that is more recent may therefore show as a discrepancy, an effect the skill calls sync lag.
- An asset that TRES holds but DeBank lacks is labeled Missing. Such assets are typically spam or airdrop tokens, HEX and ASCZBR among them, which DeBank filters out.
- An asset that DeBank reports but TRES does not track is labeled Untracked. Because DeBank's `all_token_list` covers all chains, tokens on chains not configured in TRES fall into this group, and small dust amounts can as well.